The Snagajob plugin for Claude displays information about hourly jobs directly in the conversation: job details, pay, hours, shift information and details about the employer. Applying is a separate step. When the user is ready to apply for a position, they leave the chat and go to Snagajob itself.